Hana, who runs quality reports for a translation agency, sees the word "failed" beside a job and assumes the translation was poor. She is about to send it back for rework.

The label comes from Claude Managed Agents on Amazon Bedrock (beta header `managed-agents-2026-04-01`), specifically the `result` field of a `span.outcome_evaluation_end` event, which carries the grader's verdict for an outcome evaluation cycle. `failed` means the grader determined that the rubric does not apply to the deliverables. `satisfied` means the criteria were met, and the session goes idle. `interrupted` means the user sent an interrupt while evaluation was in progress. All three are terminal, so no further evaluation cycle follows.

For Hana's job, the thing to check is whether the rubric fits the deliverable. The event's `explanation` field gives a human-readable account of the verdict.